# Review notes on a Go session setup script

This script was submitted for an agent on Claude Managed Agents (beta). Its cloud environment has `limited` networking, with `allow_package_managers` set to `true` and an empty `allowed_hosts`. Neither module host is among the well-known public ones, such as `github.com` or `golang.org`, for which `proxy.golang.org` and `sum.golang.org` fully serve most modules. The `go.example.org` version is already cached by `proxy.golang.org`; the `go.example.com` version is not.

```bash
go env -w GOPRIVATE=go.example.com
go env -w GONOSUMDB=go.example.org
```

**Note 1: the host entry is missing.** `GOPRIVATE` is the second of two steps. First add `go.example.com` to `allowed_hosts`, along with any other host that stores the module's code. The entry makes the host reachable, but Anthropic's list of well-known module hosts stays as it is.

**Note 2: the two variables disagree.** When both are set, every `GOPRIVATE` host must appear in `GONOSUMDB` too:

```bash
go env -w GOPRIVATE=go.example.com
go env -w GONOSUMDB=go.example.com,go.example.org
```

**Note 3: `go.example.org` is handled correctly.** With a cached version, only the checksum lookup fails. `GONOSUMDB` covers that case without `GOPRIVATE` or an `allowed_hosts` entry.

**Note 4: timing.** Have the agent set `GOPRIVATE` in each session, before it fetches the module.

**Note 5: the proposed fallback will not lift the limit.** The author suggested allowing `goproxy.io` and `go.dev`. Like `proxy.golang.org`, they accept only some `GET` and `HEAD` requests under `limited` networking, even when listed.

**Note 6: confirm trust.** Both variables stop Go from verifying modules against `sum.golang.org`. Approve the script only if the team trusts both hosts.